**Account plugins versus local plugins in Claude Code**

Two sets of plugins can be relevant to a Claude Code user: those enabled on the user's claude.ai account and those installed locally through `/plugin`. To let Claude know which set a particular tool reports, version 2.1.275 revised that tool's description to make clear that it covers the claude.ai account set and not the local one. The tool in question is `ListPlugins`.